The `update()` method under `client.beta.agents` modifies an existing agent from the Python SDK for Claude Managed Agents (beta). Its first argument is the agent ID, and keyword arguments name the fields to change. Here `agent` is a previously created agent:

```python
updated_agent = client.beta.agents.update(
    agent.id,
    version=agent.version,
    system="You are a helpful coding agent. Always write tests.",
)

print(f"New version: {updated_agent.version}")
```

The returned object exposes the new version as `updated_agent.version`. With `version` passed, the change applies only if the agent is still at that version. Dropping the argument applies the change whatever the current version is.